A mark that disappears after 4 seconds on a shared Zoom Cobrowse SDK screen comes from the vanishing pen, whereas a persistent mark comes from the ordinary pen. For shapes there is a rectangle, for color a color picker, and for corrections an eraser along with undo/redo. Together these make up the SDK's annotation tools, as listed in the zoom-cobrowse-sdk skill in the partner-built Zoom plugin of anthropics/knowledge-work-plugins.